When AI makes part of a small business run more efficiently, the benefit is meant to show up as improved service for customers and as extra time for high-value work. That expectation covers every gain in efficiency. Small business owners meet this principle in the opening lesson of the Claude Academy course "AI Fluency for small businesses".